**Q: We're onboarding a new client to Tres Finance. My understanding is that data collection comes after uploading wallets and before checking balances. Have I got the order right?**

Yes. In the TRES Finance plugin for Claude Code, tres-data-collection-commit is the second step of the customer onboarding flow, which has three steps:

1. `tres-wallets-upload` registers the wallets in Tres.
2. `tres-data-collection-commit` runs the commit, the operation in which Tres actually fetches the on-chain state of those wallets.
3. `tres-asset-balance-validation` cross-checks the collected balances against DeBank.

The commit needs registered wallets to collect from, and the validation step checks the balances that the commit collected.